Because every lesson in Anthropic's tool use course builds on key concepts taught in the lessons before it, Anthropic advises taking the course from the beginning. The course, which teaches how to implement tool use in workflows with Claude, has six lessons and lives in the anthropics/courses repository on GitHub. Starting from the beginning means opening the lesson titled "Tool use overview".